# Translating a Claude API token request between the AWS CLI and boto3

Workload Identity Federation (WIF) lets an AWS workload reach the Claude API by exchanging a JWT that AWS signs. On the recommended path, that JWT comes from the STS operation `GetWebIdentityToken`. Shell checks usually request it with the AWS CLI and Python code with boto3, so it helps to know how one spelling maps to the other.

| Setting | AWS CLI | boto3 |
|---|---|---|
| Region | `--region us-east-1` | `region_name="us-east-1"` on the client |
| Audience | `--audience "https://api.anthropic.com"` | `Audience=["https://api.anthropic.com"]` |
| Signing algorithm | `--signing-algorithm RS256` | `SigningAlgorithm="RS256"` |
| Duration | `--duration-seconds 300` | `DurationSeconds=300` |
| Reading the JWT | `--query WebIdentityToken --output text` | `resp["WebIdentityToken"]` |

Notice that boto3 receives the audience as a list. In full, the CLI form is:

```bash
aws sts get-web-identity-token \
  --region us-east-1 \
  --audience "https://api.anthropic.com" \
  --signing-algorithm RS256 \
  --duration-seconds 300 \
  --query WebIdentityToken --output text
```

The Python equivalent is:

```python
import boto3

sts = boto3.client("sts", region_name="us-east-1")
resp = sts.get_web_identity_token(
    Audience=["https://api.anthropic.com"],
    SigningAlgorithm="RS256",
    DurationSeconds=300,
)
jwt = resp["WebIdentityToken"]
```

The region row deserves attention during a translation. Only regional STS endpoints offer `GetWebIdentityToken`. When an STS client says that the operation does not exist, pin it to a region such as `us-east-1`, and confirm that the installed AWS SDK version includes the API.

The CLI form has a practical use: it tests a WIF setup with no Anthropic SDK involved. Run it from inside the workload, then post the printed JWT to `https://api.anthropic.com/v1/oauth/token` using `curl -sS` and the header `content-type: application/json`.